# Decision guide: should searching and booking share one MCP tool?

An MCP server for a fictional room booking API has to support two tasks, finding an available room and booking it. The choice between one combined tool and two separate tools depends on how people approve tool use.

**How confirmation works.** In chat, when Claude is in Manual mode, it asks the person to confirm before it uses a tool. The person may choose to always allow a given tool.

**If you build one tool for both tasks:** a person who always allows it in order to skip search prompts has allowed bookings as well.

**If you build two tools:** the person can always allow the tool that only reads data and still confirm each booking. This is the design to choose.

The split assigns the endpoints as follows. `find_available_rooms` reads from `GET /rooms` and `GET /bookings?day=`. `book_room` changes data through `POST /bookings`. The fourth endpoint, `DELETE /bookings/{id}`, cancels a booking and gets no tool, because neither finding nor booking requires it.

**Marking the reading tool.** In version 2 of the MCP Python SDK, a tool is a Python function under the `@mcp.tool()` decorator of the server object `mcp`, and the decorator accepts annotations:

```python
@mcp.tool(annotations=ToolAnnotations(read_only_hint=True))
async def find_available_rooms(
    day: date, hour: int, people: int = 1
) -> dict[str, Any]:
    """Find rooms that are available for one hour and seat enough people."""
```

The SDK generates a tool definition from this function. There the annotation reads `"annotations": {"readOnlyHint": true}`, `day` is `{"type": "string", "format": "date"}`, and `hour` is `{"type": "integer"}`.